# Worked example: passing a target to the `gen-test` skill

The claude-code-setup plugin, in the GitHub repository anthropics/claude-plugins-official, contains a skill called claude-automation-recommender. A skill in Claude Code is packaged expertise defined in a `SKILL.md` file, and the recommender's skills reference includes sample custom skills. One of them, `gen-test`, generates tests for a file following the project's conventions.

Its folder holds two reference files beside the instructions:

```
.claude/skills/gen-test/
├── SKILL.md
└── examples/
    ├── unit-test.ts
    └── integration-test.ts
```

The `SKILL.md` links to both files as the expected patterns:

```yaml
---
name: gen-test
description: Generate tests for a file following project conventions
disable-model-invocation: true
---

Generate tests for: $ARGUMENTS

Reference these examples for the expected patterns:
- Unit tests: [examples/unit-test.ts](examples/unit-test.ts)
- Integration tests: [examples/integration-test.ts](examples/integration-test.ts)

1. Analyze the source file
2. Identify functions/methods to test
3. Generate tests matching project conventions
4. Place in appropriate test directory
```

Because `disable-model-invocation: true` is set, only the user can start this skill, by typing `/gen-test` followed by the target.

The target arrives through `$ARGUMENTS`, a placeholder that holds everything passed to the skill as one string. The reference illustrates it with `/deploy staging`, where `$ARGUMENTS` becomes "staging". In `gen-test`, the same mechanism fills the line `Generate tests for: $ARGUMENTS`.

Claude then works through the four numbered steps. It analyzes the source file, picks out the functions or methods to test, writes tests that match the project's conventions, and puts them in the appropriate test directory.

An author who left `$ARGUMENTS` out of the skill would still get the user's input. In that case the arguments are appended to the skill in the form `ARGUMENTS: <value>`.